**Waiting for Anthropic's decision**

Until Anthropic says yes, an organization that had to apply cannot treat Claude Opus 5.6 as covered by its legacy zero data retention (Legacy ZDR) arrangement, and some applicants are not approved. The requirement falls on organizations that lack an account team and don't already qualify for Enterprise Frontier Safeguards. They file the application in the Verification Portal.